**How a successful Claude Tag channel removal is confirmed**

A 200 response whose `type` is `"slack_channel_deleted"` confirms that a Slack channel has been removed from Claude Tag. The body names the removed channel in `slack_channel_id`, a string that begins with `slch_`, and repeats that value in the deprecated `id` field. This response comes from the beta Claude API endpoint `DELETE /v1/organizations/claude_tag/slack_channels/{id}` (Remove Slack Channel), and the object's type name is `BetaClaudeTagDeletedSlackChannel`.